**Practice problems: interpreting preserved-thinking replay results**

Setting: captured Claude API conversations from a model with preserved thinking (Claude Fable 5.2 or 5.1, Claude Mythos 5.2 or 5.1, Opus 5.5+, Sonnet 5.5+, Claude Haiku 5.5) are resent with the `drop_block_probe.py` script. A break means that a replayed `thinking` block no longer matches the conversation that produced it.

**Problem 1.** A colleague strips the web search tool out of the capture so that it cannot fire. Every request now fails the check. Why?

*Answer.* The tool set is one of the things compared, so the deletion turns each request into a `tool_set_changed` break. `tool_choice` lies outside the comparison, and setting it to `none` stops calls without disturbing the result.

**Problem 2.** `/v1/messages/count_tokens` returned 200 for all requests in `drop_block` mode. Is the harness clean?

*Answer.* That status does not prove it. In this mode the endpoint returns 200 and omits a failed block from the total. It has no `input_transformations` array, so it cannot count dropped blocks. Use `error` mode there to learn whether and where something broke.

**Problem 3.** A contractor replays the capture with a key from a different organization. What did the run show about the harness?

*Answer.* Nothing, because such a replay is not diagnosed. Repeat it with a key from the organization that recorded the traffic, preferably a dedicated key or workspace.

**Problem 4.** A CI script fails only when the exit code is 2. What does it overlook?

*Answer.* It passes probe code 1 (an inconclusive conversation) and, if reused for `prefix_diff.py`, that script's code 1, which signals a mismatch or chain break. The probe's 0, 1 and 2 are not a severity scale; only 0 means no break.